An event planner spends most of her day clicking through booking pages, and in late summer 2025 she hears that an AI can now do some of that clicking for her. She wants to know what the tool is and whether she can get it.

The tool is Claude in Chrome, which Anthropic announced as a pilot on August 25, 2025. It is a Claude extension for Chrome in which trusted users instruct Claude to take actions on their behalf within the browser. Access was narrow at the start: Anthropic began with controlled testing among 1,000 Max plan users, and people who wanted in joined a waitlist at claude.ai/chrome. Anthropic said it would expand access gradually as it developed stronger safety measures and built confidence through the limited preview. In August 2025, then, the planner's route was a Max plan and the waitlist.